No switch turns off usage charges on a usage-based Claude Enterprise plan, since paying for consumption is central to how the plan is priced. What an Owner can remove is the ceiling on spending, by setting a spend limit to "unlimited." The word describes the cap only, and the organization continues to pay for everything its members consume under that setting.